Suppose an administrator on Claude Platform on AWS denies `Create*`, `Update*`, `Delete*` and `Archive*` in the `aws-external-anthropic` namespace and expects environments to be frozen. The POST routes for work items, such as `POST /v1/environments/{id}/work/{work_id}/stop`, are untouched by that deny, because their AWS IAM action is `ProcessEnvironmentWork`, which matches none of the four patterns. A narrower deny on `Delete*` alone also fails to prevent archiving through `ArchiveEnvironment`. Full coverage of the write routes under `/v1/environments` comes from denying `ProcessEnvironmentWork`, `ArchiveEnvironment`, `DeleteEnvironment`, `UpdateEnvironment` and `CreateEnvironment`.